Just $0.27 USD was added to a Claude Fable 5.2 session when Anthropic's 20-issue triage job moved from no pauses ($2.23) to a 6-minute pause on every turn ($2.50), with $2.29 at 10% of turns paused. On Claude Fable 5.1 the rise was $0.33 USD, from $2.29 through $2.36 to $2.62 over the same schedules. Both gentle slopes came from the keep-alive setting, where `max_tokens: 0` requests on the unchanged prefix keep the 5-minute prompt cache from expiring.